How a Claude Managed Agents (beta) session was launched decides where the legacy Usage and Cost API's usage report attributes it. A deployment or a workspace key sends the usage to an Anthropic-managed service account, leaving `account_id` and `api_key_id` as `null`; group by `service_account_id` to see its `svac_...` ID. A Console launch, or a personal key scoped to a single workspace, ties the usage to the member who started the session; group by `account_id` to see that member's ID.